**Q: Quick check on the S&P Global earnings-preview-beta report: the news items are limited to the last 60 days, correct?**

Correct. Recent News & Developments is one of three lists on page 2 of this skill's template, from the S&P Global plugin in Anthropic's anthropics/financial-services repository. It takes 3-5 material items from the last 60 days, each with a one-line impact assessment, and it is sourced to Kensho. The other two lists come before it. Key Metrics Beyond Headline EPS has 3-5 items and is meant to be specific with numbers. Themes to Watch has 3-5 forward-looking themes, each held to 1-2 sentences at most.